When an incident develops, a legal team needs to see which regulatory notifications are required, what must be preserved, and where privilege is a concern. It also needs to know which contracts, insurance policies or other agreements the incident may touch. The incident brief of the `/brief` skill, part of the legal plugin in Anthropic's knowledge-work-plugins repository, puts the notification, preservation and privilege matters under "Immediate Legal Considerations" and the possibly implicated agreements under "Relevant Agreements".